**Error handling, tool list scoping and server configuration in MCP**

A contributor interested in uniform error handling on every Model Context Protocol (MCP) surface, in scoping capabilities for tool lists following Specification Enhancement Proposal SEP-2575, or in a secure way to give servers configuration options will find all three on the roadmap of 2026-11-16. They are topics the maintainers want to examine, not firm commitments, and they come in addition to the prioritized deliverables of caching and HTTP over stdio. All three sit in the priority area called HTTP-Native Transport Unification and Hardening.